**Tasks too nuanced for rules-based systems**

Evaluating candidate fit, interpreting worker feedback and resolving support issues are tedious tasks that were "too nuanced for rules-based systems," in the words of one product executive quoted in an Anthropic case study. Automating them without giving up compliance or accuracy was the stated route to cutting the manual work of screening, onboarding and supporting large numbers of frontline workers. The speaker was Salim Jernite, Chief Product Officer of Fountain, a platform for frontline workforce management.